Site managers using a construction-reporting tool sometimes paste a whole month of machine logs into the chat box. The agent call fails, and the developer spends an hour hunting for a broken bracket in JSON that turns out to be valid.

The status code would have pointed the right way. In Claude Managed Agents (beta), a request whose body exceeds the maximum allowed size fails with HTTP 413 and error type `request_too_large`. A request that is malformed, or that lacks required parameters, fails with HTTP 400 and `invalid_request_error` instead. The remedies differ accordingly. After a 400 the developer inspects the structure of the request and looks for a required field that was left out, such as `name` when creating an environment. After a 413 the structure is not the complaint, and the tool should ask the manager to send less text.